**Diagnosing a refused MCP connection or a marketplace without updates in Claude Code**

When a remote HTTP MCP server refuses the connection, its JSON-RPC error message can be read on that server's page in `/mcp`, in the row labeled "Server message". When a managed marketplace receives no automatic updates, `/status` names it and gives the reason in the "Marketplace auto-update" row. These two diagnostics date from Claude Code 2.1.329 (November 19, 2026).